Ruby's `feed_messages` method performs a take-over on the Claude API tool runner (beta): your code sends the assistant message and the tool results, and the tool function does not run. Call it inside `each_message`:

```ruby
runner.feed_messages(
  { role: "assistant", content: message.content },
  { role: "user", content: tool_results }
)
```

Turns handled this way are not counted by `max_iterations`, the runner's bound on the whole loop, so keep a counter of your own to limit them.